**What's the recovery procedure when a Claude tool runner job ends with output that didn't fit my schema?**

Detect it on the final message, then begin again with a fresh runner that omits the failed turn. On models later than Claude 5.5, this rare case is marked by the stop reason `schema_enforcement_failed`. In Python, with the beta tool runner and `get_weather` defined through `@beta_tool`:

```python
def start_runner():
    return client.beta.messages.tool_runner(
        model="claude-opus-5-6",
        max_tokens=1024,
        tools=[get_weather],
        messages=[{"role": "user", "content": "Is it raining in Lisbon?"}],
    )

final_message = start_runner().until_done()
if final_message.stop_reason == "schema_enforcement_failed":
    final_message = start_runner().until_done()
```

This example retries from the original question, so the failed turn is never sent. With a JSON output format, the runner can raise a parse error instead, so handle that too.